The Claude add-ins for Excel, PowerPoint, Word, and Outlook can stream activity data to an OpenTelemetry collector that the customer organization runs as its own. Anthropic describes this option for the Enterprise plan. Three kinds of data can be streamed to the collector: prompts, tool calls, and document references.